A Google identity token for Claude API Workload Identity Federation (WIF) does not have to come from a handwritten HTTP request to the Google Cloud metadata server. The gcloud CLI offers an alternative, with `--audiences` naming the Anthropic audience and `--include-email` asking for the service account's email in the token. The command is `gcloud auth print-identity-token`:

```bash
gcloud auth print-identity-token \
  --audiences="https://api.anthropic.com" \
  --include-email
```